# One server, two roles: the nested requests in connector sign-up

Signing in with Claude, a Beta Service whose endpoints and behavior can change, lets new users create an account with a product while they add its connector in Claude. The developer's authorization server plays two roles in this flow. It first receives Claude's request, which asks for access to the person's account. It then sends its own sign-in request to `auth.claude.com` to ask who the person is.

Each role has its own client ID. Claude's request looks like this:

```text
https://auth.example.com/authorize?response_type=code&client_id=CLAUDE_CLIENT_ID&...&idp_hint=claude
```

`CLAUDE_CLIENT_ID` stands for the ID that the developer's server uses for Claude. The developer's OAuth app in the Claude Console has a different client ID.

The sign-in request is built like an ordinary sign-in-with-Claude request, with a few changes. Its redirect URI is the one that points to the authorization server, and none of its values may be copied from Claude's request. Its `scope` omits `offline_access`, because a new sign-in with that scope can end the refresh token that the product already holds for the person. A product that wants a refresh token asks for it when the person signs in from the product itself.

Since the two requests share no values, the server needs its own link between them, and a newly generated random value provides it. After validating Claude's request, the server saves it in the browser session under that value. The same value becomes the `state` of the sign-in request, and the `nonce` and code verifier are stored under it. When the person comes back, the returned `state` locates Claude's request. The server's pages carry the value too, so that two open tabs don't mix.